**Q: In my eval, Claude's answers follow the prompt as far as I can tell, yet they're marked wrong. What should I look at?**

Compare the prompt with the grader, the function that turns an output into a score (an exact match, a unit test, an end-state check or an LLM judge). The grader has to reward what the prompt asks for, and the two often drift apart.

One common mismatch is at a boundary: the prompt says "at least X", but the grader passes only outputs with strictly more than X. Another is in scope: the prompt asks for an explanation, while the grader checks only the final number. Drift like this penalises models that follow instructions, so read each requirement in the prompt and confirm the scoring logic agrees with it.